`client.beta.agents.create` is the Python SDK method that creates an agent in Claude Managed Agents (beta). The call below passes a name, a model and a `tools` list. It includes the built-in toolset `agent_toolset_20260401` and uses a `configs` entry to disable `web_fetch`, the tool that fetches content from a URL. The remaining built-in tools keep their default enabled state.

```python
agent = client.beta.agents.create(
    name="Coding Assistant",
    model="claude-opus-5-6",
    tools=[
        {
            "type": "agent_toolset_20260401",
            "configs": [
                {"name": "web_fetch", "enabled": False},
            ],
        },
    ],
)
```